**Q: Say we revise the consent form halfway through the trial. What does the NIH/FDA protocol template have us commit to for people who already signed the older version?**

The commitment is to make a determination, and new consent is not described as automatic. Both example compliance statements in the NIH/FDA clinical trial protocol template, which is bundled with Anthropic's clinical-trial-protocol skill, say that all changes to the consent form will be approved by the Institutional Review Board (IRB). They then state that a determination will be made on whether new consent needs to be obtained from participants who provided consent using a previously approved consent form. Since the two statements share this language, the commitment holds whether the author selects statement (1) or statement (2).